# Choosing a value for `--server-auto-mode-lists` on a Claude Code self-hosted runner

In Claude Code self-hosted environments (public beta, Team and Enterprise plans), Anthropic's control plane can send rule lists for the auto mode classifier along with a session and ask the runner to apply them. An admin of your organization may have written some of the entries. The runner flag `--server-auto-mode-lists`, which needs Claude Code v2.1.295 or later, decides which lists get through.

Three lists exist:

- A `soft_deny` entry blocks an action, unless the user explicitly asked for it or an `allow` exception covers it.
- An `allow` entry is an exception to a `soft_deny` entry.
- An `environment` entry can move the classifier either way, toward allowing more or allowing less.

| Value | `environment` | `soft_deny` | `allow` |
| :- | :- | :- | :- |
| `no-allow` (default) | applied | applied | withheld |
| `all` | applied | applied | applied |
| `none` | withheld | withheld | withheld |

**Keep `no-allow`** to receive the blocks without their exceptions. It doesn't exclude every loosening, because an `environment` entry can still permit more.

**Pick `all`** when the exceptions should arrive together with the rules they qualify.

**Pick `none`** when nothing in these lists may loosen the classifier. The cost is that the `soft_deny` restrictions are dropped too.

The flag only filters. No setting on the runner causes the control plane to ask for the lists to be applied, and when it doesn't ask, a session gets no list under any of the three values. Starting the runner with `--log-level debug` shows which case occurred for each session. An invalid value for `--server-auto-mode-lists` stops the runner at startup.